**Q: During a certificate option change on our Claude Enterprise MCP tunnel, can we decide which install answers? We'd like traffic to stay on the current one until the very end.**

Plan for both installs to serve traffic. In Claude Enterprise, you change an MCP tunnel's certificate option by replacing the running install: you set up a second install that uses the new option, and it takes over when the first is removed. For as long as the two are connected, either one can receive any request. The overlap also uses capacity, because both installs count toward the tunnel limits, including the total of three tunnel clients (pods and hosts). Make sure that any replacement of the tunnel's certificate authority (CA) is finished before you begin.